**My understanding is that the Zoom plugin's design-mcp-workflow skill has Claude classify the problem before it recommends MCP or REST. Have I got that right?**

Yes. Step one of the workflow in that skill, which ships with the partner-built Zoom plugin in anthropics/knowledge-work-plugins, reads: "Decide whether the problem is agentic tooling, deterministic automation, or both." Agentic tooling corresponds to Claude or another MCP-capable client working with Zoom through tool calls, while deterministic automation corresponds to deterministic API code. The third answer, both, is allowed explicitly, so a problem does not have to be forced into a single category. This decision comes ahead of the routing steps, which send MCP-only tasks and hybrid tasks to different references.